# Deck, Guide or Workbook? Choosing a Piece of the pK-12 Train the Trainer Kit

A facilitator using the Claude Academy course "AI Fluency for pK-12: Train the Trainer" has three ready-to-use pieces to draw on: a deck, a facilitator guide and a learner workbook. The table matches each need to a piece and its location in the course.

| What you need | Piece | Where it is |
|---|---|---|
| Something to put on the projector | Deck | Lesson "Deck and facilitator guide" |
| What to cover and how to set up activities | Facilitator guide | Lesson "Deck and facilitator guide" |
| Something for teachers to work in | Learner workbook | Last lesson of the course |

**Choose the deck** when the question is what the room should see. It holds the complete workshop, one slide after another, and is ready for projection.

**Choose the facilitator guide** when the question is how to lead a given slide. Every slide has its key points and activity setup there, which is what lets you run the session confidently.

**Choose the learner workbook** when the question is what participants should do. You hand this hands-on companion to your teachers so that they practice the 4Ds firsthand. They follow along in it during the session, reviewing key points and completing exercises as they go. Their responses can be downloaded or printed, so they keep them once the session ends.